Before a C++ application can reach audio, video or any other feature helper in the Zoom Video SDK for Linux, it needs the object from which those helpers are fetched. The Linux architecture guide in the Zoom plugin for Claude explains that features are exposed through a singleton hierarchy, so the first call obtains the main singleton and later calls retrieve helpers from it. The function that supplies that `IZoomVideoSDK` pointer is `CreateZoomVideoSDKObj()`.

```cpp
IZoomVideoSDK* video_sdk_obj = CreateZoomVideoSDKObj();
IZoomVideoSDKAudioHelper* audio = video_sdk_obj->getAudioHelper();
```